Did the Claude API answer with an error, or was it never reached? In the Anthropic C# SDK, the exception type tells these cases apart. An error response from the API surfaces as `AnthropicApiException`. A failure to connect to the API surfaces as `AnthropicIOException`. A .NET service that logs connection problems separately from API errors can therefore branch on the type. Code that handles every SDK failure the same way can catch a single class instead, because both of these types, along with the rest of the SDK's exceptions, derive from `AnthropicException`.